**Hiding wiki spaces, folders, and projects from Claude in Slack**

An unshared Google Drive folder stays out of Claude's view when it works in Slack, since the dedicated Google account it uses sees only folders shared with it. The same idea carries over to other tools. A Confluence space or wiki page remains unreachable unless the service account has read access to it, and a tracker project remains unreachable unless the service account was added to it. Granting only what is needed in these ways is the account-level scoping that Claude Tag connectors rely on.